**We were about to assign an engineer to write a Bitsight API integration so our analysts could query it through Claude. Do we actually have to build that ourselves?**

Not necessarily. The Bitsight MCP server already connects Claude to your organization's Bitsight data and to the full Bitsight API. An analyst asks in plain language, with no integration to build and no API calls to write by hand. According to Bitsight's listing in the Claude marketplace, Claude then finds the right operation across 1,000+ endpoints. Those endpoints cover security ratings, findings, alerts, vendor portfolios, third-party risk, and threat intelligence.